Replay Theater, an example Claude Code mod (a plugin with a hooks module) in anthropics/claude-code-playground, demonstrates two hook patterns for recording work. First, it records from the `tool.call` hook and always passes the call on with `next(e)`. Second, it groups work by turn with `turn.start` and `turn.complete`, skipping subagent turns. Edits made by subagents are still included in the main turn's replay.

```text
tool.call       record, then next(e)
turn.start      group work by turn
turn.complete   group work by turn
```